# Five assumptions about the Plugins API that do not hold

The Plugins API manages plugins in Claude Enterprise organizations through an Enterprise Admin API key. Each statement below sounds reasonable and is wrong.

**"Status `200` means that the whole archive arrived."** A download of a version's `.zip` file can be cut short and still carry `200`. The response does not state the archive's size either, so the check is to open the file.

**"The server's file name is fine for storage."** The `Content-Disposition` name is derived from the plugin's name and is not unique. Build the name from the plugin ID and the version ID.

**"Every plugin has installation settings."** These settings control who can use an organization-owned plugin. A member-owned plugin has shares instead, and the installation settings endpoints return `404` for it. The `{target}` in those paths is also strict: it is the literal `organization` or a group's `rbac_group_` ID from `GET /v1/organizations/rbac_groups` (scope `read:rbac_groups`), and any other value returns `400`.

**"A `503` on a setting write needs investigation before a retry."** When several installation-setting writes for one plugin arrive together, the server takes them in turn and may answer some with `503` and `x-should-retry: true` without applying them. Repeating such a write after a second or two is safe. Sending the writes one at a time is the recommended pattern.

**"The Activity Feed lists all archive downloads."** The Compliance API Activity Feed can log a `claude_plugin_archive_accessed` event when a member-owned plugin's archive is downloaded, and possibly another for each repeat. The event identifies the key (`api_actor`), plugin, marketplace, version and owning member by ID only. Files are returned even if no event is written, and downloads of organization-owned archives are not recorded.